**Is there a way to give a Managed Agents session a friendlier name than its ID, and how long can it be?**

Yes, use `title`. The Claude API's beta Update Session endpoint (`POST /v1/sessions/{session_id}`) takes `title` as the session's human-readable label. The parameter is optional, and its value may be a string or null.

A string has to be between 1 and 500 characters long, which rules out an empty string as well as anything past 500. A request body with only the title looks like this:

```json
{
  "title": "Order #1234 inquiry"
}
```

The updated session object that comes back carries the value in its own `title` field.